Level 3 files, the extra materials bundled beside `SKILL.md` in an Agent Skill on Claude Platform, are opened by Claude only when they are referenced. `SKILL.md` is the Skill's main instruction file, and a reference can be a single line in it:

```markdown
For advanced form filling, see [FORMS.md](FORMS.md).
```

With that pointer in place, Claude can read `FORMS.md` using an additional bash command. When the instructions mention an executable script instead, Claude runs it through bash.